`which -a claude` on macOS/Linux and `where.exe claude` in Windows PowerShell list every `claude` binary found in PATH, which is the first step in finding conflicting Claude Code installations.

```bash
which -a claude
```

```powershell
where.exe claude
```

On macOS or Linux, `claude not found`, a `no claude in` line, or no output at all means that no `claude` is on PATH. The Windows equivalent is `INFO: Could not find files for the given pattern(s).`